A freelance illustrator spends most of her working day in a Claude conversation, drafting client emails and planning deliverables. Each time she wants to record hours or see how much of a job's budget is left, she has to switch to another app, and she often forgets to go back and do it.

She keeps her hours in Harvest, and the Claude marketplace lists a plugin named Harvest that covers this case. It lets users track time and review projects, budgets and invoices in Harvest without leaving Claude. The listing has an "Add to Claude" link for adding it. Once it is connected, the plugin acts as the signed-in person, so the illustrator works with the same Harvest data that her role and permissions already allow her to see or change.